A professional Word document with styles, headers and footers, page numbers and proper formatting is the intended end product when Anthropic's equity research outline is used to write an initiation report. Headers, body text, tables and charts should each keep a consistent style from beginning to end. The tool named for producing this file is the DOC (DOCX) skill, and the outline being converted is `report-template.md` from the initiating-coverage skill in the anthropics/financial-services repository.